Claude for Word, the Claude add-in for Microsoft Word, asks the user to confirm before it runs a risky operation that Claude has proposed. Each confirmation should be reviewed carefully, especially when the content comes from an external source. The reason is prompt injection, an attack in which instructions hidden in a document trick Claude into unintended actions such as extracting data or changing critical content.